**I turned on Code Mode in my Claude Code settings. Since Desktop shares settings with the CLI, my Code tab sessions should have it now, shouldn't they?**

They won't. Local sessions in the Code tab of Claude Desktop do read the same configuration files as the Claude Code CLI, but Code Mode is an exception. It's an experimental feature, and Desktop sessions start without it even when your settings have it turned on.

To use Code Mode, open a terminal and run the Claude Code CLI there.